**Where the AWS region goes when posting session events**

A team that uses Claude Managed Agents through Claude Platform on AWS supplies its AWS region as part of the hostname when it posts events to a session. Instead of `api.anthropic.com`, the host follows the pattern `aws-external-anthropic.$AWS_REGION.api.aws`. Adding the session's ID and `/events` gives the address of the beta Send Events endpoint on that platform:

```
POST https://aws-external-anthropic.$AWS_REGION.api.aws/v1/sessions/$SESSION_ID/events
```